**Q: I want my Stop hook in Claude Code to tell Claude something and have it continue working, without the whole thing being flagged as a hook error. Can a hook do that?**

It can, starting with Claude Code 2.1.163. That release let Stop hooks and SubagentStop hooks return `hookSpecificOutput.additionalContext`, meaning an `additionalContext` field inside `hookSpecificOutput`. What the hook returns there is given to Claude as feedback, and the turn keeps going. The response is not labeled a hook error. The 2.1.163 change names exactly two hook types, Stop and SubagentStop, so it covers your Stop hook and a SubagentStop hook alike.